The spec, the math and the workbook behind an owner's recurring report pack have a single owner among the skills of Anthropic's Small Business plugin, and that owner is `report-builder`. Because of this division of work, the skill that delivers the pack on a cadence leaves that logic alone. That delivering skill is report-pack, and its list of things to avoid tells Claude: "Do not rebuild the report logic here."